A report on Claude Academy progress needs to know who enrolled, in which course, how far they got and when. The Claude API supplies the member in `actor`, the course in `course_id` and `course_title`, the progress in `status`, and the times in `created_at`, `updated_at` and `badge_issued_at`. The fields `id` and `type` identify the record itself. These nine fields make up each enrollment object in the `data` array from List Academy Enrollments, a beta endpoint for Claude Enterprise organizations holding an Admin API key with `read:academy`. It excludes Claude Platform (Claude Console) organizations and any organization with HIPAA readiness enabled.